# How the PDF Viewer Plugin Connects to Its Server

The PDF Viewer plugin, kept in the `pdf-viewer` folder of Anthropic's knowledge-work-plugins GitHub repository, lets a user view, annotate and sign PDFs in a live interactive viewer and then download the annotated copy. It relies on an MCP server, a program that makes tools available to Claude through the Model Context Protocol.

That server is local. The plugin does not use a remote connector, and the PDF server runs on the user's own machine, started through `npx`, a command-line tool for running Node.js packages.

The plugin's connector documentation lists one server:

| Category | Server | How it runs |
|---|---|---|
| PDF viewer & annotator | `@modelcontextprotocol/server-pdf` | Local stdio via `npx` (auto-installed) |

The last column carries three details. "Local" places the process on the user's computer. "Stdio" is short for standard input and output, the streams over which the server communicates. "Auto-installed" means that the package is installed automatically.

Authentication is absent from this arrangement. The `@modelcontextprotocol/server-pdf` server asks for no API keys and no authentication of any kind, so the user has no credentials to obtain or enter before opening a document. A person who runs `/pdf-viewer:open` to load a PDF, or `/pdf-viewer:fill-form` to complete its form fields interactively, works through this locally running server without signing in to it.